**Q: My plan is to flag an organization as nonexistent in our inventory whenever the Compliance API settings call gives a 404. Safe?**

No. A 404 Not Found from the effective organization settings endpoint (`GET /v1/compliance/organizations/{org_uuid}/settings`) tells you nothing about whether the organization exists. Four different situations produce the same response:

1. The organization is unknown.
2. The ID in the path is not a valid UUID.
3. The organization sits outside your parent organization's tree.
4. Your parent organization does not have access to this endpoint.

In the fourth case, your logic would mark real, linked organizations as missing. To learn which organizations your key covers, call `GET /v1/compliance/organizations` instead. If all settings requests return 404, contact your Anthropic representative.